**How can my Inference hooks server tell which team a user belongs to?**

*I'm new to this and want different rules for Finance and Engineering. Does the request include anything about teams?*

Read `actor.groups` in the frame, the JSON body that Anthropic sends to your AI security server (the HTTPS service that returns allow or deny verdicts for Inference hooks, a Claude Enterprise feature). It names the groups the user is in, both those created in claude.ai and those provisioned by your identity provider. Memberships arrive as a list of objects, each giving one group's `name`:

```json
"actor": {
  "type": "user",
  "id": "user_01AbCdEfGhIjKlMnOpQrStUv",
  "email_address": "alice@example.com",
  "groups": [{ "name": "Finance" }]
}
```

An empty list means the user is in no groups. Null or absent is a separate case: the groups aren't known.